**Checking a Bundle's Slack attachments from the command line**

With an API key and a Bundle identifier (starting with `capp_`) stored in environment variables, one curl command shows which of the organization's Slack channels and workspaces a Claude Tag Bundle is attached to:

```bash
curl https://api.anthropic.com/v1/organizations/claude_tag/bundles/$BUNDLE_ID/targets \
    -H 'anthropic-version: 2026-10-21' \
    -H 'anthropic-beta: experimental-claude-tag-2026-10-21' \
    -H "Authorization: Bearer $ANTHROPIC_API_KEY"
```

Authentication happens through the `Authorization` header, where the word `Bearer` precedes the key. The command is a GET request to the Claude API's beta List Bundle Targets endpoint.